# Adding Agents or Rebuilding Around Them: A Comparison of Three Views

Accenture, Boston Consulting Group (BCG) and Deloitte each distinguished a narrower way of adopting AI agents from a broader one in Anthropic's 2026 State of AI Agents report.

| Firm | Narrower approach | Broader approach |
|---|---|---|
| Accenture | Deploying agents as a technology implementation challenge | Transforming around agents as a reinvention imperative |
| BCG | Agents as a tack-on to legacy processes | End-to-end transformation with agents at the center |
| Deloitte | Unifying the IT estate alone | Unifying the workforce behind the transformation as well |

Accenture's statement was: "2026 will separate enterprises that deployed AI agents from those that transformed around them." It argued that the ceiling on return on investment (ROI) isn't set by the technology. It is set by willingness to redistribute authority, redesign workflows and trust intelligent systems with consequential decisions. Accenture predicted incremental gains for companies on the implementation path, and compounding advantages "that become impossible to replicate" for those on the reinvention path.

BCG drew on its client work. It reported that clients realize profit-and-loss (P&L) impact faster when they transform systems end-to-end, and it said AI transformation must serve a business strategy, with the business challenges to solve as a North Star. BCG framed the timing this way: "If 2025 was the 'year of agents', 2026 will be the year we start to put them to work."

Deloitte concentrated on employees, who need to adopt new processes without regressing to old behaviors. It called for clear communication about how agents improve outcomes and the workplace experience, upskilling beyond tool training, and incentives to participate. Deloitte held that agent deployment and human behavior change need to happen in tandem.